Stage lighting presets at a concert hall changed overnight, with no Claude conversation to explain it. The developer traces the call to an intern's script on the office network, which had sent it to the gateway installed for Claude.

That gateway is the proxy of a Claude Enterprise MCP tunnel, and the behavior is expected. The proxy doesn't authenticate its caller, so any process that can reach it, including one in your own network, can reach the MCP servers behind it. The tunnel doesn't authenticate to those servers either.

The fix belongs on the lighting server. Require OAuth on it, and on every other MCP server behind the tunnel, as the MCP authorization specification describes (https://modelcontextprotocol.io/specification/2025-11-25/basic/authorization). Then check whether OAuth sign-in through the tunnel also has to be set up.